An architect noted "wait for legal review" on a client's deal after a phone call. Days later the client emails about pricing, and he asks Claude to clean up HubSpot. He doesn't want his own reminder erased.

The `crm-autopilot` skill in Anthropic's small-business plugin tells Claude not to overwrite an owner-set `hs_next_step`, the deal's next-step field, because a recent email suggests something different. The owner's value may reflect context the skill can't see, such as a phone call, a Slack thread or a private note, and overwriting it erases real work. Claude is to show the current value, propose the change explicitly, and wait for approval. The skill's example asks:

> Propose appending or replacing? Current → Proposed: "wait for legal review" → "wait for legal review; then schedule pricing review." Approve?

The field changes only after the architect approves.